Routing an on-demand runner by repository is possible because Claude Code passes git details to the `spawn-runner` hook of a self-hosted environment (public beta, Team and Enterprise plans). To pick a runner that has the session's first repository pre-warmed, read its URL from `CLAUDE_RUNNER_PRIMARY_REPO_URL`. The requested branch, SHA, tag or full reference name for it is in `CLAUDE_RUNNER_PRIMARY_REPO_REVISION`. A hook that routes on a secondary repository parses the JSON array of `{url, revision}` entries in `CLAUDE_RUNNER_REPO_SOURCES`. Any of the three is empty when no such value exists.